# Decision guide: how far did a Claude Code request get toward the gateway?

When Claude Code runs through an LLM gateway, the proxy an organization places in front of the model provider, the symptom shows where the request stopped. Work through these questions in order.

**Did the session pick up the address?** If you route to a cloud provider through the gateway, start `claude` from the shell that holds the provider variables and run `/status`. An Amazon Bedrock route lists `API provider: Amazon Bedrock`, `Bedrock base URL: https://llm-gateway.example.com/bedrock`, and `AWS auth skipped` on the Status tab. A missing base URL row means the variable didn't reach the session.

**Did anything answer?** `Connection refused — a firewall or proxy may be blocking it (ConnectionRefused)` appears when nothing responds at the address. `Can't reach the API server — check your internet or DNS (ENOTFOUND)` appears when the hostname doesn't resolve. The parenthesized code varies, and a silent pause often comes first while Claude Code retries with backoff. The address is wrong, or a VPN or firewall is in the way. A curl test fails at once for the same reason. Confirm the URL and network path with the gateway team.

**Was the answer an API response?** `API returned an empty or malformed response (HTTP 200)` means the gateway or an intermediate proxy sent back something else, often an HTML error or login page. Test with curl and fix that gateway route.

**Was the credential accepted?** A `401` about an invalid or unrecognized token, like LiteLLM's `Invalid proxy server token passed`, means the gateway didn't issue the credential or doesn't read the header carrying it. Verify the variable for your credential kind, and regenerate a revoked key at the gateway.